Catching logic-level vulnerabilities takes deeper analysis than fixed pattern matching offers. An agent that reasons about code context and adjusts its approach every run can reach that depth, with the side effect that two runs over unchanged code may not report identical results. Claude Security (beta, Enterprise plans) is built this way on purpose, so differences between its scans of the same code reflect its stochastic design, unlike the fixed matching of a traditional static analyzer.